**Q: My assumption is that the `:admin` version of a Zoom Events scope lists extra endpoints the plain one doesn't. Correct?**

Not for the Zoom Events scopes covering files, hubs, registrants, reports, sessions and speakers. The classic OAuth scopes reference in the Zoom plugin (Anthropic's knowledge-work-plugins repository) shows each of these permissions in a plain form and an `:admin` form, such as `zoom_events_sessions:read` and `zoom_events_sessions:read:admin`. Both members of each pair have the same associated APIs, sometimes listed in a different order. The descriptions can differ in wording: `zoom_events_file:write` is "zoom events file upload", while `zoom_events_file:write:admin` is "zoom events file upload account level", and the two still name the same three upload APIs.